**Q: What does the JSON from Claude's `cost_report` look like?**

A `cost_report` response from the Usage & Cost Admin API has two levels. The outer one is a `data` array of time buckets, each covering a span of time. A bucket has a `starting_at` timestamp, whose first 10 characters are the date, and a `results` list. Entries in `results` include `amount`, `currency`, `workspace_id` and `description`; the Claude Cookbook's example groups by `workspace_id` and `description` when it reads them. Because the date sits on the bucket and the figures sit on the results, you read the response with a nested loop. In Python, with `response` as the parsed JSON:

```python
for bucket in response.get("data", []):
    date = bucket["starting_at"][:10]
    for result in bucket["results"]:
        print(date,
              result.get("workspace_id", ""),
              result.get("description", ""),
              result.get("currency", "USD"),
              result.get("amount", 0))
```